A help desk technician named Aiko keeps emailing staff to close and reopen Claude Desktop after each settings change. Some people ignore the emails for days.

Claude for Government already covers this. Most Config changes take effect when the member restarts the application. Claude Desktop prompts for the restart, and it requires the restart once the **Restart deadline for configuration changes** has passed. That deadline turns an ignorable prompt into a required restart without any reminder emails.

A few settings skip the restart. On Claude Desktop 2.2553.0 and later, they take effect in a running application, and the **Claude Desktop banner** is one example. When a member reports that a new banner hasn't appeared in an open window, Aiko can check whether their Claude Desktop version is 2.2553.0 or later.